**Ask an eval engineer: "My new tool config scored zero everywhere"**

*Question.* I am hill-climbing a Claude-powered agent with `/claude-api hillclimb`: change one thing, re-run a fixed eval, compare. Last round I edited a tool config, started the pass at full concurrency, and left. Many cases came back as zeros. Was the idea bad?

*Answer.* You cannot tell yet, because there are two infrastructure explanations to rule out.

The first is a rejected setting. Tool configs, model parameters and `effort` are validated server-side at create or call time, unlike prompt text. Some runners degrade a validation error into retries or scored zeros and finish the whole set anyway. The defense is a premise probe: run a single case, confirm the lever is accepted, and check that it is echoed back wherever the response exposes it. A loud error on one case is the cheap way to fail.

The second is contention. Running up to the rate limit is the right goal, since the loop moves only as fast as each pass completes, but it depends on retries that back off with jitter (randomized delay). On shared quota, a hot retry loop turns somebody else's traffic burst into your zeros.

Open `errors.jsonl`, where retries, timeouts and served-model mismatches for the round are logged. If its profile differs grossly from the baseline's, the score is not comparable: void the round and run it again.

Before the next pass you walk away from, or any expensive one, send a canary: one case whose errors and latency you compare with baseline. Hold the round if they look degraded.